**Computer use on my Mac got pickier after I updated Claude Code. It turns down some actions, and it gave up on an app that was slow to open. Is that a bug?**

Both behaviors match intentional changes in Claude Code 2.1.329 (November 19, 2026). That release updated computer use on macOS to newer safety rules, with the result that some actions are refused and some apps have less access.

It also put a time limit on starting apps: computer use on macOS was changed to give up on an app launch that has not finished after 30 seconds. A slow-starting app that needs longer than that will hit the limit. Both changes were listed for macOS.